Nadia built a tool server for her team's inventory system and uses it daily in her terminal. When she sets up an automated cloud job that needs it, the server is missing from the list of available integrations.

She added the MCP server locally with `claude mcp add`, which stores it on her machine and not on her claude.ai account. A Claude Code cloud scheduled task (research preview) lists connectors, the claude.ai integrations on the account, so local servers do not appear there.

Nadia has two routes. She can add the server as a connector at claude.ai/customize/connectors. Or, if the task has one repository, she can declare the server in a `.mcp.json` file committed to that repository. The second route has an exception: when the task runs as threads in a project, the server has to be added as a connector.